**Did the settings hook fail, or did the guard skip it?**

A Claude Code mod's settings value can go missing because its hook hit an error or because the built-in guard passed over it. Start Claude Code with `--debug` and search the debug log for `settings.read` to tell which. A failure calls for fixing the reported error, and it's logged as your mod's name followed by `settings.read hook skipped`. A guard skip is resolved by an administrator installing the mod among the organization's own mods, and its line names your mod before `settings.read bypassed by cc-plugin-sec-default`.